# Safeguards storage and transcripts storage compared

In the Anthropic Terraform provider, the `inference_data_privacy` block of `anthropic_beta_workspace` has three optional members: `human_review`, `safeguards_storage` and `transcripts_storage`. The two storage members are written alike but cover different data.

| | `safeguards_storage` | `transcripts_storage` |
|---|---|---|
| Data covered | What Anthropic's safeguards systems retain for the Workspace | Copies of the Workspace's transcripts and its cases |
| `external` | Data goes to the named External Storage once the attach takes effect | Copies go to the named External Storage once the attach takes effect |
| `internal` | Data goes to Anthropic's storage or, on a cloud provider's platform, to that provider's storage | No copies are made |

Cases are Anthropic's safety findings about the Workspace's transcripts. For both members `internal` means no External Storage, yet the outcomes differ, as the last row shows. `safeguards_storage` takes one of `external`, `internal` or `none`. A new workspace with no `transcripts_storage` gets `internal`, and an existing one keeps its value.

```terraform
betas = ["efs-2026-10-01"]
inference_data_privacy = {
  safeguards_storage  = { external = { external_storage_id = "estrg_..." } }
  transcripts_storage = { internal = {} }
}
```

The `external_storage_id` names the External Storage and starts with `estrg_`. One exception applies through Claude Platform on AWS: storage whose `provider_config.type` is `aws` is identified by its bucket ARN, `arn:<partition>:s3:::<bucket_name>`, where `<partition>` is the partition of the bucket's region.

An apply that sets this block fails without `efs-2026-10-01` in `betas`. Anthropic must also have enabled the organization for External Storage before `transcripts_storage` or an `external` `safeguards_storage` is set, or the apply fails with a 400.